**Q: Odd one. My normal Claude Code sessions stopped showing the bypass permissions warning ages ago, but `claude agents` still pops it up. I thought the setting applied everywhere?**

It depends on where the setting lives. The key `skipDangerousModePermissionPrompt` records that you accepted the warning dialog for `bypassPermissions` mode. Interactive Claude Code sessions count the key as your acceptance when it's set in `.claude/settings.local.json` or in a file passed with `--settings`. `claude agents` doesn't count it in those places, so it can show the warning that your interactive sessions skip.

Check those two locations to confirm the cause. Whether or not you find the key there, accept the warning when it appears. Accepting adds the key to `~/.claude/settings.json`, which is where `claude agents` looks for it.